**Specification excerpt: an internal access-request bot for Claude Platform**

**Purpose.** Employees ask the bot to join or leave a workspace, the compartment that holds one team's Claude API keys and resources. The bot calls the Admin API with organization-level credentials.

**Join.** One call adds an existing organization member and sets the workspace role. The prototype uses the Anthropic Python SDK:

```python
import anthropic

client = anthropic.Anthropic()

member = client.organization.workspaces.members.add(
    "wrkspc_01JwQvzr7rXLA5AGx3HKfFUJ",
    user_id="user_01WxYzAbCdEfGhJkMnPqRsTu",
    workspace_role="workspace_developer",
)
```

The bot confirms by echoing `member.user_id` and `member.workspace_role`.

**Leave.** Removal names the user first and passes the workspace by keyword:

```python
removed_member = client.organization.workspaces.members.remove(
    "user_01WxYzAbCdEfGhJkMnPqRsTu",
    workspace_id="wrkspc_01JwQvzr7rXLA5AGx3HKfFUJ",
)
```

The reply quotes `removed_member.user_id`. The bot declines leave requests from organization admins and billing members, who cannot be removed from workspaces while they hold those roles.

**Implementation language.** If production code is written in Go or C#, the workspace namespace becomes `client.Organization.Workspaces`. Java and Rust spell it `client.organization().workspaces()`, and PHP spells it `$client->organization->workspaces`.

**Out of scope: cloud platforms.** On Claude Platform on AWS and Claude Models on Google Cloud (Anthropic managed), cloud IAM governs access, and no members or workspace roles are assigned. Developer API key types do not choose the workspace there, because each request names it. Admin API workspace calls on those platforms go to the platform's base URL with the platform's credentials.

**Out of scope: MCP tunnel changes.** The bot grants workspace roles only. Changing MCP tunnels in the Claude Console depends on the organization role: admins can manage them, while organization developers can only view them. Such requests are forwarded to an organization admin.